When an agent needs to draw or highlight on the screen being shared in a Zoom Cobrowse SDK session, the setting to pass is `features: { annotations: true }`. It goes in the same options object as `sdkKey` and `token`, which is handed to `new ZoomCobrowse({ ... })`. The Zoom plugin in Anthropic's knowledge-work-plugins repository documents this capability in its Cobrowse SDK features reference under the name Annotations.

```javascript
const cobrowse = new ZoomCobrowse({
  sdkKey: SDK_KEY,
  token: token,
  features: { annotations: true }
});
```